**A one-line instruction isn't enough**

Dmitri wrote "tidy up the backlog" as the instruction for a job that runs every weeknight. In a live chat he could have explained what he meant, but nobody is there to explain at night.

His job is a Claude Code cloud scheduled task, a research preview feature, and the prompt is its most important part. Claude runs that saved prompt each time the task fires. Because the task runs autonomously, the prompt must be self-contained and explicit about two things: what to do, and what success looks like.

Dmitri gives the task a descriptive name and rewrites the prompt:

```text
Read issues opened since the last run. Apply labels and assign
an owner based on the area of code referenced. Post a summary
to Slack. The run succeeds when every new issue has a label
and an owner and the summary is posted.
```